**I want to pause span export from the Claude API during collector maintenance. If I disable the telemetry destination, the backlog arrives once I turn it back on, right?**

There is no backlog. Spans produced while a telemetry destination is disabled aren't delivered later, so that destination will have a gap for the whole period. Plan the maintenance window with that in mind.

To stop deliveries to the OpenTelemetry endpoint, send this body to `POST /v1/organizations/telemetry_destinations/{destination_id}`:

```json
{ "state": { "type": "disabled" } }
```

If the destination is already disabled when you send this, it keeps its existing `reason`. The `state` field can't be `null`; omit it to leave the state unchanged.